Adding poorly matched companies to a lead list just to reach a row count destroys the ranking, and the ranking is described as the entire value of what gets delivered. So when a customer profile is genuinely narrow and, say, just 12 matching companies exist, the right output is those 12 along with a statement that the list is short for that reason. Claude is given this rule by lead-finder, a skill in Anthropic's Small Business plugin.